A wedding florist keeps forgetting to ask for her recurring reports during busy weeks. She would prefer that the work happen at set times without her having to start it by hand.

The Claude for Small Business plugin covers this: it can set each of its workflows to run on a schedule that the owner chooses. The plugin is installed in Claude Cowork, the desktop app where Claude works directly with files and connected tools. The timing is the florist's decision, and it applies workflow by workflow. One example is the weekly brief, `/monday-brief`. When it is set to "weekly" during setup, it runs at the same time every Monday.